**Q: I'm going through the Ploy plugin's tools in Claude before our team adopts it. Which ones have names tied to sites, visitors, documents and the like?**

Eleven of the 24 tools on the Claude marketplace listing for Ploy, an AI marketing platform, fit that description:

- `ploy_sites`, `ploy_site_status`, `ploy_site_publish`, `ploy_site_publish_status`
- `ploy_visitors`, `ploy_form_submissions`
- `ploy_artifact`, `ploy_artifacts`
- `ploy_document`, `ploy_documents`
- `ploydb_column`

Two pairs differ only by a final "s": `ploy_artifact` and `ploy_artifacts` are separate tools, as are `ploy_document` and `ploy_documents`. The name `ploydb_column` is the only one in the whole list that starts with `ploydb_` instead of `ploy_`. The remaining 13 tools include `ploy_start`, `ploy_stop` and `ploy_update`.